A finding on a page from Anthropic's session-report skill for Claude Code is one line of fixed markup, a `take` div holding a `fig` div and a `txt` div. The skill's example reads:

```html
<div class="take bad"><div class="fig">41.2%</div><div class="txt"><b>cc-monitor</b> consumed 41% of the week across just 3 sessions</div></div>
```

The `.fig` holds one short number: a percentage, a count, or a multiplier like `12×`. The `.txt` holds one plain-English sentence naming the project, skill or prompt, with the subject wrapped in `<b>`.